**I run assays at the bench and have honestly never used an AI tool for anything. I assume the AI Fluency for Scientists course is meant for the bioinformatics people down the hall?**

It is meant for you as much as for them. The Claude Academy course AI Fluency for Scientists (beta) is written for working scientists in the life sciences, and that audience explicitly covers bench, computational and clinical scientists. Prior experience with AI is not required, so never having used an AI tool does not rule you out.